Inference hooks, which send governed prompts to an organization's AI security server for an allow or deny verdict, are available to Claude Enterprise organizations. Configuring them requires the `organization:manage` permission in claude.ai, and only the Owner and Primary owner roles hold it. Claude Platform organizations, meaning API access through the Platform, are out of scope. The feature is also not available on Amazon Bedrock or Google Cloud.